`github.com/anthropics/anthropic-sdk-go/v2/foundry` is the Go package of Anthropic's SDK for Claude in Microsoft Foundry. Go programs that authenticate with Microsoft Entra ID fetch the Azure Identity library, `azidentity`, as well:

```bash
go get github.com/anthropics/anthropic-sdk-go/v2/foundry

# For Entra ID authentication, also install the Azure Identity library
go get github.com/Azure/azure-sdk-for-go/sdk/azidentity
```

The C# counterpart is a package called `Anthropic.Foundry`, installed through the `dotnet` command:

```bash
dotnet add package Anthropic.Foundry
```

Each is the platform-specific piece that gives its language's Anthropic client SDK support for Foundry.